**Anthropic Java SDK 2.74.0: streaming client and Google Cloud module**

Anthropic Java SDK 2.74.0 (2026-10-20) changed both the client and the Google Cloud module. The client began yielding server-sent events, the messages that a server pushes over an open HTTP response, even when their event names are unrecognized. The Google Cloud module switched to the v1 endpoints and gained the organization endpoint.